An hour after shipping customer labels on Claude API requests, a developer at a helpdesk company pulls three months of usage to see whether they work. The first call times out. A second attempt shows mostly unlabeled traffic and nothing from today.

The labels are user profile IDs, and the report comes from the Usage and Cost Analytics API, which is in beta. A long range can time out, and it mixes in traffic from before the IDs were being sent. The missing recent data is a delay: usage typically shows up within 4 hours and can take as long as 24. The developer should wait, then request a short, recent range such as one day, with `group_by[]=user_profile_id`, `limit=1000`, and no `time_bucket_width`. After paging through the report, they compare the `null` row's `requests` with the total across all rows.